**Q: We trialed Claude API fast mode together with a tighter response format, and completion time improved. How do I write up the result fairly?**

Separate the paid gain from the free one. Fast mode (the `speed` field on a request) buys speed with dollars, so measure it on your own workload, count its cost against your cost limit, and show beside it what the no-cost changes achieve on their own. In your trial, that means a run with the tighter format alone.

Fewer output tokens, through an output shape or a lower effort level, move the same latency term at no added cost. Those changes need the eval as much as fast mode does: a shape can cut needed content, and lower effort trades some capability.